**How does Claude back up the movements in the middle of a roll-forward when it uses Anthropic's month-end-closer plugin? Our reviewers will want to see where each number came from.**

Each activity line is tied to a query against the general ledger (GL). The roll-forward skill in the month-end-closer plugin of anthropics/financial-services tells Claude to build that query from three parts: the account, a date range and a journal-source filter. The query runs through the internal-gl MCP, and Claude is told to cite it. This applies to every line between the beginning and ending balances, namely additions, accruals, reversals, payments, reclasses and FX translation. A reviewer looking at the accruals line, for example, should find the GL query that supports it.